Standard cost and quote history are not available to the Claude for Manufacturing plugin through Infor M3, and Claude is instructed to say so a single time, when the M3 connector is tested during onboarding. That test confirms the account by reading back four returned values: company, division, facility and warehouse. The call that the `onboarding` skill specifies for it is `MNS150MI_GetUserData_CurrentUser`.